**Markers in a litigation-legal practice profile, compared**

The cold-start-interview skill of the litigation-legal plugin (anthropics/claude-for-legal on GitHub) writes a practice profile, the CLAUDE.md configuration that later outputs draw on. It uses distinct markers for distinct kinds of incompleteness or doubt.

| Marker | What it signals |
|---|---|
| `[PLACEHOLDER]` | The user deliberately chose to skip the question. |
| `[PENDING]` | The field was unanswered when the user paused setup. |
| `LIMITED DATA` footer | The seed documents (uploaded exemplars such as a seed brief) were thin. |
| `[premise flagged — verify]` | A legal fact the user stated conflicts with Claude's understanding or with pasted material. |

These are not interchangeable. The skill forbids silent gaps, so a `[PLACEHOLDER]` must never stand for a question that merely scrolled past, and `LIMITED DATA` must never cover questions the interview failed to ask. To make each skip a real decision, Claude is told to review all captured answers before writing, list whatever was skipped, answered with a placeholder or contradictory, and ask whether to fill those items now or leave them as placeholders.

`[PENDING]` appears only in a partial configuration, written when the user says "pause", "stop" or "let me come back to this". That file begins with a comment:

```
<!-- SETUP PAUSED AT: [section name] — run /litigation-legal:cold-start-interview to resume -->
```

The premise flag arises during the conversation. When a user gives a rule citation, statute number, case name, deadline, threshold, jurisdiction or registration number that Claude can sanity-check, the check comes before the fact is recorded, and any conflict goes back to the user for confirmation. The skill's reason is that a wrong fact in CLAUDE.md propagates into every future output.